**Staging messages on a thread without calling the API**

An agent sometimes has a message ready before it wants Claude to respond. The SDK helper for message threads, the Messages API beta that continues a server-held conversation, can take such messages without sending anything. Messages added this way also stay staged if a turn is refused, and the following turn sends them in a new create request. PHP stages them with `$thread->append(...)`, C# and Go with `thread.Append(...)`, and the Python, TypeScript, Java and Ruby SDKs with `thread.append(...)`.